# Questions and answers: the Zoom plugin's Video SDK Windows runbook

**Is `RUNBOOK.md` the file that starts the skill?**
No. In the Video SDK Windows skill of the partner-built Zoom plugin (anthropics/knowledge-work-plugins), `SKILL.md` is the entrypoint. The preflight runbook is a recommended operational convention, and it is not a required skill file.

**What does the runbook cover, and in what order?**
It has eight parts. Five confirmations come first: integration surface, required credentials, lifecycle order, event/state handling, and cleanup and upgrade posture. Quick probes are sixth, a fast decision tree is seventh, and source checkpoints come last.

**Is it written for Meeting SDK apps?**
Its opening check is to confirm that the integration is a Video SDK custom session flow for Windows, as opposed to the Meeting SDK. The UI and state should respond to session events and should not rely on meeting semantics.

**Is anything extra needed on a wrapper platform?**
Yes. Wrapper platforms require JS/native bridge synchronization checks as part of that same opening step.

**What does "cleanup and upgrade posture" ask for?**
The fifth part has three items. The app should leave or end the session and release its helper/client resources. It should remove listeners so that callbacks are not duplicated on rejoin. The developer should re-check SDK version compatibility ahead of deployment updates.